**Stable goal, frequently changing interface**

Some applications change their UI often while the outcome a user wants remains constant. For that situation Anthropic suggests a playback setting in which a recorded demonstration supplies only hints and Claude's prompt directs it toward the final result. The suggested preparation has two stages: a model first condenses the recording into a summary, and the computer use model then receives that summary. In Anthropic's computer and browser use best-practices article of May 13, 2026, this setting is called Goal-oriented mode.